A slide-deck builder passes `container`, with skills listed inside it, on its calls to Claude. Its developer is trimming follow-up requests and has two ideas: name the container only on the opening call, and add backup models only on turns that seem important.

Neither works on a message thread, the Claude API beta (header `message-threads-2026-08-12`) where later turns send just the new messages.

The API doesn't store the container `id`, so `container` belongs on every request that uses it. The `skills` inside it are a fixed field and must match the create request. A different value gets a 400 error coded `thread_fingerprint_mismatch`, and a new skill set calls for a new thread.

Server-side fallback is configured through the `fallbacks` field, which a thread treats as all-or-nothing. The builder decides before the create request, then sends `fallbacks` on every request of that thread or on none.